`config/mcp-proxy.yaml` configures mcp-proxy, Anthropic's proxy for MCP tunnels, in the Docker quickstart driven by `/create-docker-mcp-tunnel`. It sets the listen address, the log level, the tunnel domain, the TLS certificate and key paths, and the routes to upstream MCP servers. The `tunnel_domain` key is required, because the proxy strips it from the incoming hostname to find the subdomain to look up in `routes`. The placeholder is replaced with the tunnel's real domain.

```yaml
listen_addr: ":8080"
log_level: info
tunnel_domain: <TUNNEL_DOMAIN>
tls:
  cert_file: /data/tls.crt
  key_file: /data/tls.key
routes:
  echo: http://hello-mcp:9000
```